# Code review: an environment that reaches the Claude API

A pull request creates this cloud environment for Claude Managed Agents (beta) with the Python SDK. Its description says that a Claude API key will be stored in a vault for the agent, and that a second service key will be pasted into the system prompt.

```python
environment = client.beta.environments.create(
    name="support-agent",
    config={
        "type": "cloud",
        "networking": {
            "type": "limited",
            "allowed_hosts": ["example.com", "api.anthropic.com"],
        },
    },
)
```

**Blocking: the Claude API key.** An agent should hold neither a Claude API key nor a Claude API access token, and a vault does not make either one safe. Sandbox code can use the credential to call the Claude API directly and do whatever it permits, including starting or deleting sessions and using web search and web fetch. The agent's tool settings, approvals and budget do not apply to those calls. In a `limited` environment, the calls are possible only when `allowed_hosts` lets the sandbox reach `api.anthropic.com`, which this list does. Drop the key and remove the host.

**Blocking: the key in the system prompt.** Secrets stay out of system prompts, agent definitions and messages. Store this one in a vault, and pass the vault's ID in `vault_ids` when creating the session or deployment.

**Question: `example.com`.** In `allowed_hosts`, this entry matches exactly `example.com`, so `www.example.com` is not reachable. A web tool's `allowed_domains` list works differently: the same entry there covers the domain and every subdomain. If the agent needs only `www.example.com`, list that exact host. If it needs the site and all subdomains, list `example.com` and `*.example.com` together, since the wildcard alone excludes the bare domain.